**Which Git hosting services lose SSH access in Claude Desktop chats and tasks**

An administrator preparing Claude for Government or Claude Desktop on third-party (3P) for the January 4, 2027 readiness date has two Git services to move off SSH: Azure DevOps and AWS CodeCommit. Under the older-servers security change, the `git` commands that Claude runs in chats and tasks will no longer work with either one over SSH, and HTTPS is the replacement. 3P deployments using the Enterprise Admin Console are affected too, even though their users don't see the warning notice.